# Claude apps gateway: questions from the network team

**What address does the gateway need?**
A private address is the usual choice. Place the gateway behind a VPN or an internal load balancer, under a hostname that resolves to private addresses only, such as RFC 1918 space or CGNAT `100.64.0.0/10`. Claude Code accepts that wherever users' machines are addressed.

**Will the gateway see real client IPs behind our load balancer?**
If the load balancer appends client addresses to `X-Forwarded-For`, add its source ranges to `listen.trusted_proxies`. Before that's done, the gateway applies `access_control` lists to the load balancer's IP, records that IP in audit events, and puts all developers under one per-IP sign-in limit.

**What idle timeout should we set?**
One that is longer than the gateway's keepalive interval. A default like the ALB's 60 seconds keeps a quiet stream open.

**What keeps a silent stream alive?**
For `provider: anthropic`, the Anthropic API's pings pass through the gateway. For all other upstreams, the gateway writes its own SSE `ping` when a stream has been silent for roughly 15 seconds. Versions before v2.1.229 stay silent on those other upstreams, so update them or raise the timeout.

**Does the gateway stop developers from calling the provider directly?**
No. Anyone with their own credential can go around it, and closing that route is your network policy decision. One way is to permit egress to `api.anthropic.com` from the gateway alone. Doing so breaks the WebFetch domain safety check, which contacts that host from every developer's machine, so put `skipWebFetchPreflight: true` in the managed policy to turn the check off.